**Q: I'm new to Claude Code and keep retyping the same long shell commands in it. Is there anything that can finish them for me?**

Claude Code 2.1.14 added history-based autocomplete in bash mode, the mode associated with the `!` character. You type part of a command and press Tab, and Claude Code completes it. The completions come from your bash command history, so the feature draws on commands that you have run before. For a long command you repeat often, typing its first few characters in bash mode and pressing Tab replaces retyping the whole line.